**Newbie question: how does a Claude Managed Agents agent even know that a skill in my GitHub repo exists, and when does it open the file?**

It happens in two stages. First, when a cloud-sandbox session mounts your repository through the `github_repository` resource, the root `.claude/skills` directory is scanned at session start. For every skill found, the agent is shown three things: the name, the description and the path in the sandbox. Second, when a task matches a skill, the agent reads that skill's `SKILL.md`, along with any scripts or resources shipped with it. `SKILL.md` follows the same format as custom skills uploaded through the Skills API, so there is no separate repository format to learn. Self-hosted sandboxes can't load repository skills.